**Q: Our engineers use Claude Code and our operations staff use Cowork on their desktops. Can both groups work with Covered Models under our BAA?**

Yes, under specific conditions. Your organization must be on a HIPAA-ready Claude Enterprise plan, with the HIPAA configuration applied to Claude Code (local mode) and Claude Cowork (local mode). "Local mode" means the session runs on a member's own computer. Members can then use Covered Models, which require 30-day data retention, in both products under Anthropic's Business Associate Agreement (BAA).

Your engineers should know one exception. Claude Code can't use Covered Models while the organization has zero data retention (ZDR) for Claude Code, unless Anthropic has expressly authorized it for your organization.